Each new hostel that joins a guest-review reply service gets one welcome message on the house. The developer, working in Python, wants the shortest call that keeps the usage under the hostel's name while the service picks up the cost.

Linked billing (Claude Platform OAuth, beta) allows this with an ordinary Messages call. The request goes out as the operator service account, the service's own credential, and names the hostel's user profile. With no `billing_policy`, the service pays and the beta header is optional:

```python
client = anthropic.Anthropic()

message = client.messages.create(
    model="claude-opus-5-6",
    max_tokens=1024,
    messages=[{"role": "user", "content": "Hello, Claude"}],
    user_profile_id="uprof_01HV9Z",
)
```

The SDK turns `user_profile_id` into the `anthropic-user-profile-id` header, so the request counts in that profile's usage. This call fails for an organization that Anthropic has limited to billing customers, which gets `linked_billing_required` back.